**Swapping Claude Sonnet 5.6 for Claude Fable 5.2 by changing just the model name. Any hidden default that shifts?**

Yes, `effort` does. This parameter steers how deeply the model thinks, and its default on the Claude API depends on the model:

| Default | Models |
| :---- | :---- |
| `high` | Claude Fable 5.1, Claude Fable 5.2 |
| `medium` | Claude Opus 5.6, Claude Sonnet 5.6, Claude Haiku 5.5 |

If your requests leave `effort` unset, your swap moves them from `medium` to `high`. Set the value explicitly when you want a particular level. You aren't locked into one choice for a whole conversation either: per-message effort changes the level partway through without invalidating the prompt cache.